**Q: The Claude Compliance API shows `action: "edited"` for our published MCP directory listing. That means the public listing already shows the change, right?**

Not necessarily. On an `mcp_directory_server_updated` activity from `GET /v1/compliance/activities`, `edited` means that the MCP (Model Context Protocol) directory listing, or the information kept for its review, was saved. Most edits to a published listing then wait for review, so the activity confirms a save and not a published change.

Two related `action` values describe other steps. `submitted` means a draft listing was sent for review. `pending_edit_discarded` means an edit that had not yet been published was discarded. More `action` values may be added over time.